A team is moving its data-pipeline repair agent from hand-written API loops to Claude Managed Agents. The old version let the working model ask a second model for guidance, and the team is looking for where to paste that tool definition in the new setup.

Managed Agents sessions support an advisor, a model that gives the agent advice, but it is not declared as a tool. It is configured as the `advisor` member of the agent's `multiagent` block, with the shape `{"type": "enabled", "model": ...}`:

```python
"multiagent": {
    "advisor": {"type": "enabled", "model": ...}
}
```

The `model` field names the advisor model. This differs from the Claude API's beta advisor tool, which is an entry in a request's `tools` list. The team therefore expresses the advisor in the agent's configuration instead of carrying the tool definition over.